**Incident review (illustrative): lost memory edits after a container restart**

*System.* Claude Managed Agents (beta) sessions run on a self-hosted worker built with the Python SDK, in Docker, on a long-lived host. Each session has a memory store, which the worker mounts as a directory under `/mnt/memory/` and syncs back to the store.

*What happened.* An operator stopped the container mid-session. Its signal handler canceled the worker correctly, but the container had been started with no `--stop-timeout`, so Docker sent SIGKILL 10 seconds after the stop signal. Teardown had not run, and a killed process runs none.

*Impact.* Edits that the agent had made since the last sync never reached the store. When the next session attached that store, the worker logged:

```
something already exists at the memory store's path
```

*Diagnosis.* That message has two possible causes. Either a second session on the same filesystem is using the path, or a killed worker left its directory behind. The team first checked whether any worker was still running a session on that path. Had there been one, the right move was to leave the directory alone, because that worker removes it when it finishes with the session. There was none, so they removed the directory named in the log line and accepted the loss of its unsynced edits.

*Actions.*
- Start Python workers with `--stop-timeout 210` on `docker run` (60 for other workers), or use an equal orchestrator grace period.
- Stop workers with SIGTERM, leaving time to end a tool call and upload changed files.
- After any kill on a long-lived host, clear the leftover store directory before the store is attached again. Single-session, discarded sandboxes are exempt.